An e-commerce platform team tags every internal resource with 22 labels: owner, cost center, release train and so on. A sync script is supposed to copy them onto each Claude agent, along with a paragraph explaining what the agent is for.

Claude Managed Agents gives an agent two optional annotation fields in `agents.create()`. `description` describes the agent in up to 2048 characters, which suits the paragraph. `metadata` holds arbitrary key-value pairs under three limits: at most 16 pairs, keys of at most 64 characters and values of at most 512 characters. The script must drop or merge six labels and check lengths. In TypeScript:

```ts
const agent = await client.beta.agents.create({
  name: "Catalog Assistant",
  model: "claude-opus-5-6",
  description: "Cleans up product listings for the catalog team.",
  metadata: { owner: "catalog", cost_center: "retail-04" },
});
```